How does a company choose and test an AI model when its users differ widely from one another? Daniel, a product manager, has to propose an evaluation process and does not know what to track. The on-demand webinar "Building for production ready use-cases: How Lovable scales with Claude," from Anthropic and Lovable, covers how the app development platform Lovable handles this. It explains how Lovable evaluates and implements LLMs (large language models) in production to support diverse user personas, that is, different types of users. It also covers what Lovable measures in terms of performance and how Lovable develops with Claude to ship the best outcomes for its customers in velocity and code quality. Daniel can find these topics in the webinar at https://claude.com/resources/webinars/production-ready-use-cases-lovable.